If Claude Code keeps asking for confirmation each time you try to make a session reachable from your phone or browser, you have not yet accepted Remote Control's one-time confirmation. A refusal isn't permanent: declining in the terminal stops the server from starting, and **Never mind** or Esc in the dialog prevents the connection, but both lead to another prompt on your next attempt. To accept, type `y` at `Enable Remote Control? (y/n)` after running `claude remote-control`, or select **Enable Remote Control** in the dialog that `/remote-control` opens in a CLI session.